**Who is Cardboard actually for? I run a small business and have never learned editing software.**

You fit the intended audience. Cardboard, an AI video editor listed as a plugin in the Claude marketplace, is aimed at people and teams who need video without learning a timeline, the view in which video editing software lays out clips in sequence. Small business owners are named in its listing. So are creators, bloggers, youtubers, podcasters, marketers, engineers, founders, designers, product managers, builders, editors and educators. Instead of arranging clips yourself, you describe the video you want and review the edit in the chat.